**Q: I administer Claude Code for our engineering org. How do I turn off auto mode for the command line and VS Code?**

Add this setting to your managed settings:

```
"disableAutoMode": "disable"
```

According to Anthropic's March 2026 guidance for admins, that setting disables auto mode for the Claude Code CLI and the VS Code extension. Auto mode is the permissions mode in which Claude makes permission decisions on the user's behalf, with safeguards monitoring actions before they run. The value is the string `"disable"`. The Claude desktop app is handled differently: auto mode is disabled by default there and can be toggled on using Organization Settings -> Claude Code.